Run Deployment Now is a beta endpoint of the Claude API that runs a deployment immediately. It is called with the HTTP method POST on a path that carries the deployment's identifier and ends in `/run`:

```
POST /v1/deployments/{deployment_id}/run
```

The `{deployment_id}` placeholder is replaced with the unique identifier of the deployment. The response is a `BetaManagedAgentsDeploymentRun` object, the record of that single execution.